**Decision guide: write a Claude tool schema by hand or generate it?**

Once a tool function exists, Claude tool use calls for a JSON schema that states which arguments the function expects and how to use it. Claude reads this schema as documentation in order to understand when and how to call the tool. There are two ways to produce it.

**Writing it from scratch.** You compose the schema yourself and apply the best practices yourself.

**Letting Claude generate it.** This is the easier route. Copy the tool function into Claude, include Anthropic's tool use documentation as context, and ask for a JSON schema for tool calling. A suitable prompt is: "Write a valid JSON schema spec for the purposes of tool calling for this function. Follow the best practices listed in the attached documentation." The second sentence refers to the attached documentation, so the function and the documentation both belong in the message. When the schema comes back, copy it into your code file.

Pick generation if you have a finished function and would like to skip writing JSON by hand. Pick manual writing if you prefer to word every field yourself.

Whichever route you take, check the tool's `description` field, which is crucial for helping Claude understand the tool. Four questions cover the best practices:

- Does it explain what the tool does?
- Does it say when to use the tool?
- Does it state what the tool returns?
- Is it about 3-4 sentences long?